An orchestrator, the agent that delegates work, can either block until every helper returns or communicate with the helpers asynchronously. With Claude Fable 5, the asynchronous option is preferred. The prompt should also spell out when delegating makes sense, and delegation should be used often. These helpers are parallel subagents, which Claude Fable 5 dispatches more readily than earlier models did.